"Can we just stay on the old header and skip the migration?" a developer at a pet-sitting marketplace asked in early July 2026. Her Claude Managed Agents memory store calls sent `managed-agents-2026-04-01`, and a colleague had suggested adding the new beta header next to it to be safe.

The July 2, 2026 release note ruled out both plans. On memory store endpoints, `agent-memory-2026-07-22` replaced `managed-agents-2026-04-01`, and sending the two together returns a `400` error. Staying put only delayed the change: `managed-agents-2026-04-01` was set to adopt the same memory-listing behavior on July 22, 2026. That behavior includes a server-defined order with `order_by` and `order` ignored, plus stricter `depth` and `path_prefix` rules.

The fitting move was one header on memory store requests, with the listing code updated to match:

```
anthropic-beta: agent-memory-2026-07-22
```